A travel-booking agent built on the Claude API passes 71% of its test cases. The developer's dashboard shows that multi-city trips fail most often, so he guesses the prompt needs more text about itineraries. He adds it, reruns the tests, and the score stays put.

He skipped a discipline that the `/claude-api hillclimb` workflow insists on. When hill-climbing, that is, improving a Claude-powered app in rounds against a fixed eval of scored cases, the workflow calls for reading the actual transcripts rather than pattern-matching on summary statistics. A transcript is the record of what happened in one case.

His dashboard told him where failures cluster, and he filled in the cause by guessing. In the next round he opens the failing multi-city transcripts, follows what the agent did in each one, and picks a codebase change from what he sees there before running the eval again.